**Finding when and where fetched content came from**

An application using the web fetch tool in the beta Claude Messages API may want to show the address of fetched material and the time of retrieval. The address is the `url` string, and the time is `retrieved_at`, formatted as ISO 8601. Because the timestamp is nullable, check for null before parsing it. The material itself arrives in `content` as a `document` block. All three fields are part of the block type `web_fetch_result`.